**Q: A teammate told me Claude Code refuses `/model sonnet[1m]` behind a gateway unless it can see usage credits. Still true?**

That describes older versions. Before v2.1.229, Claude Code rejected `/model sonnet[1m]`, the command that picks Sonnet with the 1 million token context window, when it couldn't confirm usage credits on the account in one configuration: `ANTHROPIC_BASE_URL` pointed at an LLM gateway and the saved claude.ai login was still the active credential.

From v2.1.229 on, Claude Code doesn't check your plan's usage credits in that setup. The `[1m]` options remain available in `/model`, and the gateway determines whether the request succeeds. Plan requirements are checked only when Claude Code connects to the Anthropic API directly.